When a Claude API request goes over its allowed number of advisor consultations, the outcome shows up inside a result block. The allowance is the optional `max_uses` cap on the beta advisor tool (`advisor_20260301`), through which an executor model consults a higher-intelligence advisor model. Exceeding it yields `{"type": "advisor_tool_result_error", "error_code": "max_uses_exceeded"}`. That error object is one member of the union that makes up the `content` field of the `advisor_tool_result` block.